The `auto` policy for tool permissions in Claude Managed Agents (beta) lets the server weigh your intent. A `user.message` event from your client can lead the server to allow a call that it would otherwise deny. A subagent's session thread supplies no such intent, for two reasons: your client posts no messages in that thread, and whatever the primary thread's agent sends to the subagent doesn't count as coming from you.